Union accessor methods in the Anthropic Go SDK give access to subproperties of a request union, the kind of struct whose variants are `Of`-prefixed fields. They are called on the union struct and return a pointer to the value when it is present. Check the pointer against nil, then read or assign through it. In this illustrative case the ZIP code of an owner's address is updated:

```go
if address := animal.GetOwner().GetAddress(); address != nil {
	address.ZipCode = 94304
}
```